The Artifacts tab is where Claude saves artifacts on paid plans. Artifacts are the outputs that you create with Claude, including designs, decks, living documents, code, diagrams, and interactive tools. Because they are kept in the tab, you can keep editing them and keep sharing them. The condition to remember is that this saving applies to paid Claude plans.